**I switched on "Block all mobile apps" and assumed that meant no Claude on phones at all. One of my team says she's still chatting with it in her phone's browser. Is that a bug?**

It's expected. The Mobile app restriction setting, on Team and Enterprise plans, applies to the Claude Mobile apps and nothing else. Claude on the web falls outside it, including when the web version is opened in a phone's browser, so your colleague can still sign in that way. Claude Desktop is unaffected too.

Even the strictest option, Block all mobile apps, only stops Claude for iOS, Claude for Android, Claude for Intune, and Claude Duet's mobile apps.